**Operations memo: who answers when a Managed Agents tool call stops and waits**

This memo covers Go services that run Claude Managed Agents through the beta `client.Beta` namespace of the Anthropic Go SDK.

A permission policy is a setting on an agent's toolset. With the `auto` policy, which needs Go SDK 1.72.0 or later, a tool call can pause until someone approves it. The reply comes from your application, inside the event loop that reads the session's event stream. A service that selects `auto` therefore needs an event loop that is ready to answer paused calls.

The policy is selected with an empty struct placed in the `OfAuto` variant of a union, and that union is the value of `PermissionPolicy` in the toolset's `DefaultConfig`:

```go
DefaultConfig: anthropic.BetaManagedAgentsAgentToolsetDefaultConfigParams{
    PermissionPolicy: anthropic.BetaManagedAgentsAgentToolsetDefaultConfigParamsPermissionPolicyUnion{
        OfAuto: &anthropic.BetaManagedAgentsAutoPolicyParam{},
    },
},
```

Two rules govern the answer. If no person is following the run, as with a job started by a scheduler at night, the loop replies `deny`. A loop must never be written to reply `allow` to every call that pauses, whether or not someone is watching.

So that a run can be inspected afterwards, print the session's identifier, status and trace address as soon as the session has been created:

```go
fmt.Printf("Session ID: %s, status: %s\n", session.ID, session.Status)
fmt.Printf("Trace: https://platform.claude.com/workspaces/default/agents/sessions/%s\n", session.ID)
```

The word `default` in that address fits only an API key that belongs to the Default workspace. Services whose key lives in another workspace put that workspace's ID in the same position.